**The `UserListResponse` object in the Compliance API**

`UserListResponse` is an object type in the Claude API's Compliance API. Its description reads "User member information for compliance responses." The object is documented in the Users reference for organizations, under the heading "User List Response". That same reference covers the "List organization users" endpoint, which lists an organization's current user members:

```
GET /v1/compliance/organizations/{org_uuid}/users
```